**Q: Need Claude Science usage per person, pulled by script. Is there an endpoint?**

There is, if your organization is on an Enterprise plan. The Claude Enterprise Admin API, which is available on Enterprise plans only, returns Claude Science usage alongside your organization's other products. Per-member metrics come from this endpoint:

```
GET /v1/organizations/analytics/users
```

Read the `science_metrics` object in the response. It holds five Claude Science fields: `distinct_session_count`, `message_count`, `delegation_count`, `remote_compute_job_count` and `skills_used_count`. Use of the Claude Science plugin in Claude adds to counts of active members, sessions and skills, while other counts, such as messages, cover only the standalone app. The Admin API reference covers authentication and the full schema.